Reviewers on a prompt evaluation team grade streamed answers, and their spreadsheet credits every answer to `claude-opus-5-5`, the model in the request. Some of those credits may be wrong.

The team's calls to the Claude API use server-side fallback, the beta feature (header `server-side-fallback-2026-07-01`) that retries a refused request on another model inside the same API call. In a stream, that other model can take over partway through, after text has arrived. An app that logs or labels which model wrote a response should therefore watch for the handover.

The harness reads its starting value from the model in the `message_start` event. Whenever a `content_block_start` event brings a content block of type `fallback`, it replaces that value with the block's `to.model`. If the stop reason is `refusal`, no model answered and the text is discarded. The feature is available on the Claude API and on Claude Models on Google Cloud (Anthropic managed).